**Questions developers ask before running Claude's computer use tool themselves**

These answers cover `computer_toolset_20260801`, the client toolset that gives a model such as Claude Opus 5.5 member tools like `screenshot`, `left_click` and `type`. "Client" means that your application executes every call. The tool isn't currently available in Claude Managed Agents.

*Where do I write the input schema?*

You don't write one. Other tools come with an input schema that you supply, but computer use is schema-less. Its schema is built into Claude's model, and you can't modify it. One entry in `tools` is enough:

```json
{"type": "computer_toolset_20260801"}
```

*What screen does Claude work on?*

It works on a display that you provide. You can create a virtual display or connect to one that already exists. Xvfb (X Virtual Framebuffer) or a similar technology is the typical way to set this up.

*What does my answer to a call look like?*

Each `tool_use` block gets a `tool_result` that echoes the call's ID and names the toolset. In Python:

```python
{
    "type": "tool_result",
    "tool_use_id": block.id,
    "toolset_name": "computer",
    "content": "typed: quarterly report",
}
```

`content` can be a string, as here, or a list of content blocks such as a screenshot image.

*Can I drop `toolset_name` when I'm reporting an error?*

No. `"toolset_name": "computer"` belongs on every member result, and error results are member results too.

*How do I know the task has stopped needing actions?*

The agent loop is the part of your code that runs the member calls, sends the `tool_result` blocks back to Claude and reads the next response. It repeats until a response contains no member tool calls.